**I maintain a fork of k12-teacher-skills. How does the science path choose a curriculum lesson, and what does it fetch afterward?**

In Anthropic's `k12-lesson-plan-creation` skill, the Science sequence makes two Learning Commons Knowledge Graph calls once the standard is resolved:

```
find_curriculum_lessons(caseIdentifierUUID=<uuid from step 1>, author="OpenSciEd")
find_materials_for_lesson(lessonIdentifier, materialSource=["activity"])
```

The first call uses the standard's `caseIdentifierUUID` and names OpenSciEd as the author. Claude is told to select the single most relevant lesson from the results, ranking by grade-level match first and closest topic match second. The second call takes that lesson's `lessonIdentifier` and requests activity materials only.